**Choosing how a session starts**

Engineering manager Rafael shares a link that his team taps on their phones to begin refactoring work with Claude. He wants those sessions to begin with the planning option already chosen, and so far he has been adding a reminder underneath the link.

The `mode` parameter replaces the reminder. In a `claude://code/new` link to the Claude mobile app for iOS or Android, this optional parameter pre-selects the session mode in the composer for a new Claude Code session. It accepts two values, `plan` or `code`:

```
claude://code/new?mode=plan
```

The value is ignored if that mode isn't available on the user's plan. A teammate who taps the link and doesn't see the mode selected may be in that situation. The link as a whole also requires Claude Code access on the account.